Part of a C# application may need its own HTTP headers while the rest keeps using the existing Claude API client as it is. The Anthropic C# SDK handles this by copying. A lambda receives the options and returns them with a new `ExtraHeaders` dictionary through a `with` expression, and the original client stays unchanged. The method that takes this lambda and returns the copy is `WithOptions`.

```csharp
var otherWorkspace = client.WithOptions(options => options with
{
    ExtraHeaders = new Dictionary<string, string> { ["anthropic-workspace-id"] = "wrkspc_other" },
});
```